Business owners receive cold sales pitches by the dozen, and each one brought to their attention costs credibility, according to the reasoning behind one email triage rule. The rule therefore has Claude write no reply to such a pitch and keep it out of the owner's view, placing it in the "Handled" bucket alongside receipts and notifications. It is an edge case in the inbox-manager skill of Anthropic's Small Business plugin.